**The echo rule for `"toolset_name": "browser"`**

`"toolset_name": "browser"` marks a `tool_result` as the answer to a member call of the Claude API's browser use tool. The rule works in both directions: every member result must carry this exact value, and no other result may carry the field. Omitting it, changing the value, or adding it to a result whose call wasn't a member call returns `invalid_request_error`.

```json
{
  "type": "tool_result",
  "tool_use_id": "toolu_01EgTXj1FjE2FCTt2zNFWLao",
  "toolset_name": "browser",
  "content": [{ "type": "text", "text": "Clicked element ref_5." }]
}
```